**A 403 that IAM can't fix on a Claude Tag Google Cloud connection**

Some Google APIs return 403 to Claude even when IAM grants the needed permissions. This happens when the API demands its own OAuth scope, which a federated Google Cloud identity in Claude Tag can't be configured to request. Access on Google Cloud APIs is otherwise governed by IAM. The credential carries one fixed scope in every case, `https://www.googleapis.com/auth/cloud-platform`.